Quantium's work on enterprise-scale Claude Code rollouts involves helping clients redesign how they build software with AI in the loop, said Justin Spratt, Executive, AI Partnerships at the Australian AI and data analytics firm. Clients' existing delivery cycles weren't designed for it, he explained to Anthropic. In his view, adoption follows once that strategy work has been done. He said Quantium was in conversations about such rollouts at the time of the Q&A.